**The control re-run as a free noise estimate**

The no-change control re-run does a second job in eval hill-climbing on a Claude-powered app. Besides giving a current comparison score for the app without the candidate edit, it estimates the same-environment flip rate at no extra cost: how often case results change when neither the code nor the environment has. That rate marks a noise floor. The keep gate, the threshold an edit must clear to be retained, should not be set inside it.